# Troubleshooting: every request writes to the Claude prompt cache and none reads

**Symptom.** Requests to the Claude Messages API use prompt caching and share a large system context, yet each one is charged for a fresh cache write and none gets a cache read.

**Typical setup.** Blocks 1 through 5 hold static system context. Block 6 holds a timestamp and the user message. The `cache_control` parameter, which marks the cache breakpoint, sits on block 6.

**Cause.** The system writes one entry per breakpoint, a hash of the prefix ending at the marked block, and writes nothing at earlier positions. The first request therefore stores a single entry at block 6, with the timestamp included in its hash. The second request carries another timestamp, so its hash at block 6 doesn't match. The system then walks backward through blocks 5, 4, 3, 2 and 1, comparing the prefix hash at each position with the cache. No request ever wrote at those positions, so every check fails.

The backward walk, called the lookback, matches only what earlier requests wrote. Blocks 1 through 5 being identical on every call does not cause them to be cached.

**Fix.** Move `cache_control` to block 5, the last block that stays the same across requests. After the entry is written there, subsequent requests read the cached prefix.

**A change that won't help.** Automatic caching, enabled by a single top-level `cache_control` field, puts the breakpoint on the last cacheable block. In this prompt that is block 6, the one that differs every time, so the misses continue. Use an explicit breakpoint on block 5.